A publishing company confined Claude to one editorial channel so that all feedback on the trial lands in one place. The administrator then hears that several editors are chatting with Claude privately in Slack.

Claude Tag's per-scope switches, such as **Respond in all channels** and **Enable Claude Tag in this channel**, don't cover one-to-one DMs from members who have connected a Claude account. Those DMs are a separate surface and run on the member's own account. To close them off, the administrator turns off the **Allow direct messages** toggle.

Members who haven't connected a Claude account are handled separately, with a different control for stopping their direct messages. It deserves attention too, because a DM from such a member can bill to the organization while the toggle restricting who can use Claude is off.